With Enterprise Frontier Safeguards (EFS, in beta) on requests through a vendor's product, the final technical steps belong to the vendor. The company holds its own bucket and key and asks the vendor how to set them up. The vendor then connects both and switches EFS on inside its product. The Claude Console has no part in this: the company doesn't add cloud resources there for requests that go to Claude through the vendor.